**How do I get from a new-chat activity event to the chat it refers to?**

*Claude Compliance API, Activity Feed. I need the field to join on.*

Join on `claude_chat_id`. A chat-creation event has the type `claude_chat_created`, and that field holds a `claude_chat_...` ID:

```json
{
  "id": "activity_01DeFgHjKmNpQrStUvWxYzAb",
  "created_at": "2026-04-10T08:09:10Z",
  "organization_id": "org_01Wv6QeBcDfGhJkLmNpQrSt8",
  "organization_uuid": "abcdef01-2345-6789-abcd-ef0123456789",
  "actor": {
    "type": "user_actor",
    "email_address": "user@example.com",
    "user_id": "user_01TuVwXyZaBcDeFgH2JkLmN4",
    "ip_address": "192.0.2.34",
    "user_agent": "Mozilla/5.0..."
  },
  "type": "claude_chat_created",
  "claude_chat_id": "claude_chat_01CdEfGhJkMnPqRsTuVwXyZa",
  "claude_project_id": "claude_proj_01KGp4eZNug9ri4kE35RSppq"
}
```

Avoid joining on `id`, because that `activity_...` value identifies the event itself. This example record also carries a `created_at` timestamp, a `claude_project_id`, both `organization_id` and `organization_uuid`, and a `user_actor` with email address, user ID, IP address, and user agent.